`files`, `generated_files`, and `artifacts` are the three arrays on each Compliance API chat message that supply the IDs needed to download Claude Enterprise files and artifacts. Uploads at the project level get their IDs from the project attachments endpoint instead. Files and artifacts are not listed independently, with one exception: List code artifacts returns its own set of artifacts, such as Claude Docs documents.